**When I zip my Skill directory, everything ends up inside a parent folder in the archive. Will the Claude API accept that, or must I flatten it?**

One parent folder is fine. A custom Agent Skill is a directory containing `SKILL.md` along with whatever scripts or resources support it, and the upload may place `SKILL.md` in either of two positions: directly at the upload root, or at the top of a single enclosing folder. This command produces the second layout:

```bash
zip -r financial_skill.zip financial_skill/
```

Inside that archive the file sits at `financial_skill/SKILL.md`, which meets the requirement. A path with two folder levels, such as `build/financial_skill/SKILL.md`, matches neither allowed position.